A portfolio analyst names a model he heard about from a colleague at another firm and asks Claude to measure a client against it. His own firm may not have access to that model, and he expects an error message to tell him if so.

According to the portfolio-rebalance-review skill in Anthropic's Claude for Financial Advisors plugin, no error arrives. A BlackRock Advisor Center holdings read on a model outside the firm's entitlement comes back empty rather than failing: no holdings, a zero weight total, and metadata that looks like any other model's. The skill therefore tells Claude to check that a target actually carries holdings before scoring against it. The stated reason is that a silent zero target produces drift figures, the gaps between current and target allocation, that are all wrong in the same direction.